How might a company make its customer support interactions better with Claude? One way is a chatbot that is intelligent and context-aware. A team that wants to build such a chatbot has an in-depth production guide from Anthropic to follow, listed among the common Claude use cases under the name "Customer support agent."